**`CLAUDE_CODE_MCP_AUTO_BACKGROUND_MS`**

`CLAUDE_CODE_MCP_AUTO_BACKGROUND_MS` sets how many milliseconds a Model Context Protocol (MCP) tool call in Claude Code's main conversation runs before it moves to a background task. The default is two minutes, and `0` turns automatic backgrounding off. Lowering the threshold doesn't affect calls from code in Code Mode, which still wait up to ten minutes. A broader switch, `CLAUDE_CODE_DISABLE_BACKGROUND_TASKS` set to `1`, disables this backgrounding along with background commands.

```bash
CLAUDE_CODE_MCP_AUTO_BACKGROUND_MS=0 claude
```